# Design note: credential handling in a reusable Compliance API collector

A Python collector that several customers install has to accept different credentials, because the way to authenticate to `/v1/compliance/*` varies by platform and organization type.

**Branch on platform first.** On Claude Platform on AWS and on Claude Models on Google Cloud (Anthropic managed), calls use the platform's own credentials instead of a key. The collector should not ask those customers for a Compliance Access Key or an Admin API key.

**Validate keys by prefix elsewhere.** Two key types can call the Compliance API, and a regular Claude API key is not one of them, since it authenticates only calls to Claude models on the Claude API.

```python
def check_compliance_key(key: str) -> str:
    if key.startswith("sk-ant-api01-"):
        return "Compliance Access Key"
    if key.startswith("sk-ant-admin01-"):
        return "Admin API key"
    if key.startswith("sk-ant-api03-"):
        raise ValueError("A Claude API key cannot call /v1/compliance/*")
    raise ValueError("Unrecognized key prefix")
```

**Disable content features for standalone organizations.** Content endpoints, such as those for chats and files, require a Compliance Access Key. A standalone Claude Console organization, one without a parent organization, cannot create that key type, so those endpoints are unavailable to it.

**Word the setup screen carefully for Claude Enterprise.** It should never tell a customer to select the parent organization in Claude Console. The parent centralizes identity, carries no workloads, and is never displayed there; only the Claude Console organizations linked beneath it are. The screen should offer the two real options: a Compliance Access Key from claude.ai or a Console Admin API key from Claude Console.